**Withdrawn fields on `claude_code_team_memory_updated`**

`keys_deleted`, `keys_written` and `repo` are listed on the `claude_code_team_memory_updated` activity in the Claude Compliance API feed (`GET /v1/compliance/activities`), but all three are withdrawn and never populated. In place of the two key arrays, use the optional count fields. `keys_deleted_count` gives the number of Claude Code team memory entries removed, and `keys_written_count` gives the number of entries created or updated.